**Q: Argo CD manages our self-hosted Claude Managed Agents deployment on Kubernetes. Can auto-sync stay on during the upgrade?**

Turn automated sync off before you start stopping work. During the upgrade you scale the dispatcher (the component that manages sandboxes) and the servers to zero replicas and change settings. With sync on, Argo CD can revert those changes and restart what you just stopped. The same holds for any similar tool that manages the deployment.

Two conditions must both be true before you switch sync back on: everything is running again, and the source that the tool syncs from matches what you deployed.